# Code review: test cells for a multi-document city agent

A teammate submitted these Jupyter cells for a Python LlamaIndex pipeline modelled on the Claude Cookbook "Multi-document agents" notebook (March 2, 2024). Each city has a `ReActAgent` (a tool-calling agent) using Claude Opus 5.5 (`claude-opus-5-5`), with a `vector_tool` for retrieving specific context and a `summary_tool` for summarization questions.

```python
# should use Boston agent -> vector tool
response = query_engine.query("Summarize about the sports teams in Boston")

# should use Chicago agent -> summary tool
response = query_engine.query("Give me a summary on all the positive aspects of Chicago")
display(HTML(f'<p style="font-size:20px">{response}</p>'))
```

**The Boston expectation is wrong.** This is a request for a summary. In the notebook's run, the Boston agent called `summary_tool` for this exact question. Change the comment to say summary tool.

**The Chicago expectation is right.** The notebook's trace shows the Chicago agent handling this query with `summary_tool` as well.

**No test covers `vector_tool`.** Once the Boston comment is fixed, both cells exercise the same tool. Add a factual lookup such as "Who and when was Houston founded?", which the notebook routed to the Houston agent and its `vector_tool`.

**Display the answer text.** The notebook reads the final answer from `response.response` and places that inside the HTML paragraph. The Boston result is also overwritten before it is ever shown, so each query needs its own display line, and the helpers must be imported:

```python
from IPython.display import HTML, display

response = query_engine.query("Who and when was Houston founded?")
display(HTML(f'<p style="font-size:20px">{response.response}</p>'))
```

**Keep the entry point as it is.** Calling `query()` once on the top-level `query_engine` is how the notebook queries the whole system.